**Comparison: `dcf-model` and `comps-analysis` in the Model Builder Plugin**

Model Builder, found in the Claude marketplace at claude.com/marketplace/plugins/model-builder, is a plugin for building DCF, LBO, 3-statement and comps models live in Excel. Two of its skills name valuation among their purposes, and they approach it with different methods.

| | `dcf-model` | `comps-analysis` |
|---|---|---|
| What it produces | DCF (Discounted Cash Flow) models | Comparable company analyses |
| Valuation use named | Equity valuation | Public company valuation, one of its listed uses |
| Main contents | Cash flow projections and a WACC calculation | Operating metrics, valuation multiples and statistical benchmarking |

The `dcf-model` skill centers on projected cash flows. It pulls financial data from two kinds of documents, SEC filings and analyst reports, then builds the projections and calculates WACC, which stands for weighted average cost of capital.

The `comps-analysis` skill centers on comparison between companies, which is what "comps" refers to. It delivers its operating metrics, valuation multiples and statistical benchmarking in Excel/spreadsheet format. The plugin's listing describes the resulting analyses as "institutional-grade"; that label is the listing's own characterization.

An analyst who wants a value derived from cash flow projections and a WACC figure is therefore looking for `dcf-model`, whereas one who wants multiples and benchmarks across comparable companies is looking for `comps-analysis`. Both ship in the same plugin.